**`:compact_20260112` edit for the Claude Ruby SDK tool runner**

`:compact_20260112` names the server-side compaction edit when written as a Ruby symbol. Placed in the `edits` of `context_management:` and paired with the `compact-2026-01-12` beta, it has the Claude API summarize the tool runner's conversation automatically at a chosen count of input tokens. That count must be 50,000 or more.

```ruby
runner = client.beta.messages.tool_runner(
  # ...
  betas: ["compact-2026-01-12"],
  context_management: {
    edits: [{type: :compact_20260112, trigger: {type: :input_tokens, value: 100_000}}]
  }
)
```

For the SDK version on API version `2026-10-21`, this replaces `compaction_control: {enabled: true, context_token_threshold: 100_000}`.